**How do I fail a plugin eval if Claude calls a certain tool at all?**

Use a `tool_used` grader and set both bounds to zero:

```yaml
---
type: tool_used
tool: Agent
min: 0
max: 0
---
```

In Claude Code's `claude plugin eval`, this grader counts the calls Claude made to `tool` and passes when the count lies between `min` and `max`. Because `min` defaults to 1 and `max` defaults to unlimited, a grader with neither set simply requires at least one call. That default minimum is why a never-called assertion needs `min: 0` alongside `max: 0`.

The fourth option, `input_match`, is an optional regex. When you supply it, only calls whose JSON-encoded input matches it are counted.